**Spot the mistake: five install snippets for older Claude models on Amazon Bedrock**

Each setup below targets a Claude model numbered 4.6 or lower on the `bedrock-runtime` endpoint. Those models don't support API version `2026-10-21` on Bedrock, so the Anthropic SDK should come from the last major version before it became the default.

**1. Python:** `pip install -U "anthropic[bedrock]"`
The cap is missing. Use `pip install -U "anthropic[bedrock]<2"`. PHP follows the same pattern with `composer require "anthropic-ai/sdk:<1.0" aws/aws-sdk-php`, where the AWS SDK for PHP is installed in the same command.

**2. TypeScript:** `npm install @anthropic-ai/bedrock-sdk`
The package name is right, but it needs a major version: `npm install @anthropic-ai/bedrock-sdk@0`. To run Anthropic's model-listing example, add `npm install @aws-sdk/client-bedrock`.

**3. C#:** `dotnet add package Anthropic.Bedrock --version 0.14.1`, in a project that references `Anthropic` 13 and keeps its region only in the AWS configuration file.
The command is correct and the surroundings are wrong twice. `Anthropic` must be below version 13, and the region must be in the `AWS_REGION` environment variable because 0.14.1 can't read it from that file. Model listing would further need `dotnet add package AWSSDK.Bedrock`.

**4. Java (Gradle):** only `implementation("com.anthropic:anthropic-java:2.+")`
A second artifact is required: `implementation("com.anthropic:anthropic-java-bedrock:2.+")`. In Maven both use `[2.0.0,3.0.0)`. Listing models adds `software.amazon.awssdk:bedrock`.

**5. Ruby:** `gem "anthropic", "~> 1.0"` with `gem "aws-sdk-bedrock"`
The AWS gems are confused. The base setup pairs `anthropic` with `aws-sdk-bedrockruntime`, while `aws-sdk-bedrock` is the extra gem for the example that lists available models.